Showing where a case is light, without concluding anything about its merits, is the stated point of a civil element chart. Once the elements of a claim or defense have been mapped against the evidence, Claude lists those with thin support or none at all. The `claim-chart` skill in the litigation-legal plugin of Anthropic's claude-for-legal repository names this step gap detection and labels it "the killer output".